`outcome_id` is present on all three evaluation events in Claude Managed Agents (beta): `span.outcome_evaluation_start`, `span.outcome_evaluation_ongoing` and `span.outcome_evaluation_end`. It identifies the outcome, a rubric-graded task, and looks like `outc_01a...`. The end event has a second reference, `outcome_evaluation_start_id`, which is normally an event ID such as `sevt_01def...`. That second field is an empty string when a `user.interrupt` arrived before evaluation started, so it needs a check before any lookup.